**Do I have to post-process Claude's answer to match sentences back to my retrieved passages, or beg for citations in the prompt?**

Neither is needed. With `"citations": {"enabled": true}` on your `search_result` blocks (the content blocks that hold your retrieved text), you simply ask the question. A supported model such as `claude-opus-5` cites on its own: citations show up on the response's text blocks that draw on your content. In the Messages API this works the same whether a custom tool returned the blocks or you placed them at the top level of a user message. The exception is a prompt that asks for only JSON, which might produce few citations or none.